An online furniture shop generates product descriptions with Claude Fable 5.1. Its developer estimates costs in a spreadsheet that holds only the base rates, $10 per million input tokens and $50 per million output tokens. He now plans to run work in batches, cache a repeated prompt, and compare other models, and his sheet has no figures for any of that.

The Claude Platform Pricing page at https://platform.claude.com/docs/en/about-claude/pricing holds the full price list for Claude models, including batch discounts and prompt caching rates.

He should copy caching rates per model, because the price of a cache read differs between models. On Claude Fable 5.1 a cache read costs $0.25 per million tokens, which is 2.5% of base input, while on Claude Opus 5.6 it is 5%. Batch API requests get a 50% discount on input and output.